# MCP Tools and the Context Window in Claude Code 2.1.6 to 2.1.9

An MCP server gives Claude Code extra tools, and each tool comes with a description. Descriptions loaded upfront take space in the context window. Three releases in the 2.1 series changed how Claude Code handled that cost and how users controlled their servers.

Claude Code 2.1.7 enabled MCP tool search auto mode by default for all users. Under this mode, when MCP tool descriptions exceed 10% of the context window, they are deferred automatically. They are then discovered through the MCPSearch tool instead of being loaded upfront. The stated benefit is lower context usage for users with many MCP tools configured. A user who does not want the behavior can disable it by adding `MCPSearch` to `disallowedTools` in their settings.

The threshold became configurable in 2.1.9, which added the `auto:N` syntax for the auto-enable threshold. N is a percentage of the context window and ranges from 0 to 100, so `auto:25` expresses a threshold of 25 percent.

Release 2.1.6 had already made context usage easier to display. It added two fields to the input that the status line receives:

```
context_window.used_percentage
context_window.remaining_percentage
```

The same release changed how servers are switched on and off. It removed the ability to enable or disable an MCP server by @-mentioning it, and directed users to a slash command instead:

```
/mcp enable <name>
```